**Q: I see both a subject and some claims filled in on our Anthropic federation rule. I take it a token only needs to satisfy one of those to get through?**

It needs to satisfy both. The `match` block of a federation rule holds the conditions that the verified JWT (the JSON Web Token from the external OIDC identity) must satisfy for the rule to apply, and all populated matcher fields must pass.

There are four matcher fields: `audience`, `claims`, `condition` and `subject_prefix`. In your case, a JWT whose `sub` fits `subject_prefix` but whose claims differ from the `claims` map does not match the rule. The `anthropic_federation_rule` data source in the Anthropic Terraform provider exposes `match` and its four fields as read-only attributes.